**Tool result `status`, the wait tool and the related capability**

A developer who comes across a `status` field on a tool result, a tool identified as `wait_20261101`, or an `async_tools` entry under `capabilities` is looking at three parts of one feature. All three entered the Anthropic Python SDK together on 2026-12-09, in version 2.19.0. The feature they belong to is called async tools, and using these names from Python takes that version or a newer one.